A team tests adaptive thinking on Claude Sonnet 4.6, compares answer quality and latency with its earlier results, and decides to go back to a fixed thinking budget for now. The Claude API allows this on Claude Sonnet 4.6 and Claude Opus 4.6. The team waits until it is between turns, sets `thinking.type` to `"enabled"` again, and restores `budget_tokens`. One consequence to plan for is a prompt cache miss on the next request. The restored mode is extended thinking, which is deprecated on both models. In the Python SDK, the argument to `client.messages.create` becomes:

```python
thinking={"type": "enabled", "budget_tokens": 10000}
```